An orchard manager asks an irrigation agent to rebalance watering across the north blocks. Sensor queries begin with no word of explanation, and many calls follow before any text appears. She can't tell what the agent understood or how far along it is.

Both gaps match known behavior of Claude Fable 5.2, the model behind this agent. It might make its first tool call without saying what it's about to do, and it sometimes writes few progress updates over a long run of tool calls. Prompting covers both: ask for an opening line and for regular updates. The developer could put something like this in the system prompt:

```text
Before your first tool call, say in one sentence what you are about to do. Then give short, regular updates as you work.
```